`base64.StdEncoding.EncodeToString` handles the first step of sending a PDF inline to the Claude API from Go: it turns the file's bytes into a base64 string. That string goes in `anthropic.Base64PDFSourceParam`, which `anthropic.NewDocumentBlock` from the Anthropic Go SDK wraps as a document block. To request a summary, pass the block and a text instruction to a single `anthropic.NewUserMessage` call.

```go
b64 := base64.StdEncoding.EncodeToString(pdfBytes)

msg := anthropic.NewUserMessage(
    anthropic.NewDocumentBlock(anthropic.Base64PDFSourceParam{Data: b64}),
    anthropic.NewTextBlock("Summarize this document"),
)
```